**Granting access to a private plugin marketplace**

To let teammates reach a private git-hosted marketplace from Claude Code, make sure their machines can already authenticate to the repository with no prompt. Adds, installs and updates all go through `git` running non-interactively on each person's computer, so credentials must be in place beforehand. An operator cannot supply them through the catalog: Claude Code holds no git token itself, and there is nowhere in `marketplace.json` to put one.